**Lecture notes: two questions that place any Claude Platform credential**

Credentials on Claude Platform can be sorted by asking what the program does and where the organization is managed.

**Question one: does the program call Claude or manage an organization?** API keys take their names from their main jobs. A Developer API key serves APIs such as Messages, Files, and Managed Agents, all of which call Claude. An Admin API key serves APIs that manage and report on an organization, for example the Admin API (members, invites, workspaces) and the Compliance API (activity records). An Admin API key can't call Claude, which makes it useless for sending a message.

**Question two: where is the organization managed?** For administrative programs, the answer picks the credential.

- *Claude Console (`platform.claude.com`).* Use a Console Admin API key or a token with the `org:admin` scope. Either one reaches the whole organization.
- *Claude Enterprise (`claude.ai`).* Use an Enterprise Admin API key. Its scopes set its reach: the key can do what they allow.
- *Claude Platform on AWS, or Claude Models on Google Cloud (Anthropic managed).* Use that platform's credentials instead of an Admin API key.

**Where the token fits.** The `org:admin` token is the one Console option that isn't a key. It is short-lived, and it acts as a person or a service account, whereas a Console Admin API key belongs to the organization. Question one applies to it as well: when `org:admin` is the only scope the token carries, it can't call Claude.

**Check your understanding.** A script lists members of an organization managed at `claude.ai`. It manages an organization rather than calling Claude, and that organization is Claude Enterprise, so it needs an Enterprise Admin API key with suitable scopes.